A network that blocks `downloads.claude.ai` should be set to allow it for Claude Desktop SSH remote sessions. An organization unable to do so can turn to the offline installer for Claude Desktop, on the condition that its SSH hosts run Linux on x64 or arm64. Both remedies address download errors, in which the user's device failed to fetch the engine, marked `(cli archive)` in the message, or the remote server, marked `(server binary)`.